**How a Claude Code hook sees what came with a prompt**

A hook author who wants to know which images or documents accompanied a user's prompt, and where each image is stored, can get that from the hook's input as of Claude Code 2.1.348. File paths are given for the images. The information arrives in the input of `UserPromptSubmit` hooks, in a field named `attachments`.